**Which models can I list as fallbacks?**

*I thought any Claude model could go in `fallbacks`, but the API says mine isn't a valid target. Where's the real list?*

The requested model has its own list of permitted fallback models for server-side fallback, the beta feature that retries refused requests on another model. Retrieve the model you're requesting, with the `server-side-fallback` beta on the call (`server-side-fallback-2026-07-01`):

```text
GET /v1/models/{model}
```

Read the `allowed_fallback_models` field in the result and choose from it. The Claude API returns a 400 `invalid_request_error` when an entry names a model outside that list, the requested model itself, or a model you can't access.